Lars is tidying a C++ wrapper for a telepresence project on Linux. He wants one place that collects the controls for sound, camera, sharing, chat and the rest, and he has been trying to reach them through the session object.

They hang off the SDK object instead. In the Zoom Video SDK for Linux, according to the Zoom plugin in anthropics/knowledge-work-plugins, feature helpers, the objects that each control one feature, are obtained directly from the `IZoomVideoSDK*`:

```cpp
IZoomVideoSDKAudioHelper* audio = sdk->getAudioHelper();
IZoomVideoSDKVideoHelper* video = sdk->getVideoHelper();
IZoomVideoSDKShareHelper* share = sdk->getShareHelper();
IZoomVideoSDKChatHelper* chat = sdk->getChatHelper();
IZoomVideoSDKRecordingHelper* rec = sdk->getRecordingHelper();
IZoomVideoSDKLiveStreamHelper* stream = sdk->getLiveStreamHelper();
IZoomVideoSDKLiveTranscriptionHelper* trans = sdk->getLiveTranscriptionHelper();
IZoomVideoSDKCmdChannel* cmd = sdk->getCmdChannel();
```

The last one breaks the naming habit: the command channel comes from `getCmdChannel()` and its type is `IZoomVideoSDKCmdChannel*`, with no "Helper" in either name.